`test-servers/configs/subscriptions-modern-http.json` is a test server config in the MCP Inspector repository for the modern (2026-07-28) protocol era. Unlike its legacy counterpart, it has no `update_resource` tool. The omission is deliberate: a stateless modern handler is constructed per request and holds nothing between calls, so an update would be applied to a throwaway server instance and would be invisible to the next read.